**Asking the Claude user for input in the middle of a tool call**

Sometimes a remote Model Context Protocol (MCP) server connected to Claude starts handling a tool call and finds that it needs something only the person can supply. The server can send a schema, and Claude turns it into a form for the person to fill in. It can instead send a link for the person to open in a browser. The MCP feature behind both kinds of request is called elicitation, and servers that use it with Claude target specification version 2026-07-28.